Mei has a gateway hostname from the infrastructure team and a client ID from the identity team. She has to combine them into one configuration so that developers log in to the LLM gateway with their work accounts.

In Claude Code v2.1.347 or later, she can do that in `managed-settings.json` by setting `inferenceIdpOidc` together with the gateway's address. The address goes in `ANTHROPIC_BASE_URL` under `env`, and it must start with `https`:

```json
{
  "env": {
    "ANTHROPIC_BASE_URL": "https://llm-gateway.example.com"
  },
  "inferenceIdpOidc": {
    "clientId": "YOUR_CLIENT_ID",
    "issuer": "https://login.microsoftonline.com/YOUR_TENANT_ID/v2.0"
  }
}
```

Mei replaces the example address with her gateway's, puts the identity provider's client ID in `clientId`, and sets `issuer` to the provider's issuer URL. The key has Managed scope and is read only from a source on the machine, which `managed-settings.json` is.